**The Invoices section in Claude's Settings > Billing**

The Invoices section of Settings > Billing holds the invoices for a Claude Pro, Max, or Ultra plan purchased on the web. To open one:

1. Click your initials or name in the lower left corner and select "Settings" from the menu.
2. Go to Settings > Billing.
3. Find the Invoices section.
4. Click "View" next to the invoice you want.

Subscribers who paid through Claude for iOS or Claude for Android get their receipts from their Apple App Store or Google Play account instead.